A cloud administrator at an architecture firm is told to have the infrastructure ready before anyone opens Claude on the company's own provider account. The product is Claude Desktop on 3P, which routes all inference through Amazon Bedrock, Google Cloud's Agent Platform, Microsoft Foundry, or an LLM gateway.

His setup list, shared with the network, identity, and device admins, looks like this:

- Enable or deploy the models with the provider, grant the inference role, and request enough quota.
- Connect the identity provider (IdP) to the cloud provider and test sign-in with a small group.
- Open the required network hosts, and allow the app in endpoint security tools by its signing identity.
- Set provider budget alerts, and turn on cost attribution before the first user signs in.

The configuration itself can be built in the web-based Enterprise Admin Console, or built in the app and exported for MDM.